Omni Analytics, a plugin for Claude in the Claude marketplace, includes four content and document tools among the 24 that it lists. They are `searchContent`, `listDocuments`, `listDocumentQueries` and `getFolder`. Exploring the content a team has already built is one of the activities that the plugin's listing describes, alongside asking business questions and building dashboards and custom apps.